A redesigned checkout is weeks from release, and the product manager at an online bookstore must tell both the support team and the shop's buyers. The stakeholder-update skill in Anthropic's Product Management plugin treats these as two different updates. An update for cross-functional partners, meaning teams such as design, marketing, sales and support, covers what is coming that affects them, what is needed from them with deadlines, decisions that impact their team, and areas open for input. A customer update covers what is new, framed as benefits, along with what is coming soon, known issues with workarounds, and how to provide feedback. It uses no internal jargon. The support team's version would therefore carry dated requests and open questions, while the buyers' version would describe the new checkout in terms of how it benefits them.